An email and in-product notice giving a deadline 30 or more days out to decide about a personal Claude account means an Enterprise admin has started a domain claim on the organization's verified domain, something only Enterprise plans support. The recipient either brings what can move into the workspace or starts fresh. In organizations using HIPAA readiness or customer-managed encryption keys (CMEK), the notice and deadline still arrive but data can't be brought over, so the recipient exports first, knowing original uploads are excluded, and then starts fresh.